Readers of "Building Effective Agents" (anthropic.com/research/building-effective-agents) who want to see the post's common agent workflows written as code can find minimal example implementations on GitHub. The post, written by Erik Schluntz and Barry Zhang, has a reference implementation in the `anthropics/claude-cookbooks` repository under `patterns/agents`. That directory is titled the Building Effective Agents Cookbook.